**Q: The commerce-agents merchant agent blocks anything below the price floor, so a clearance sale under cost is impossible, correct?**

A: Not quite; it depends on the kind of write. In Anthropic's commerce-agents merchant agent, a price update below an item's floor is refused. A promotion that takes an item below its floor is staged instead, with a note naming the item and the floor. The reasoning in `docs/backends.md` is that a clearance below cost is a decision the operator may make knowingly, and staged merchant writes wait for a person's approval.

For the ledger to write that note, it needs the pricing information. Pass each target's `PricingContext` as `pricing=` when staging the change.